**After switching Claude models, I'm unsure whether old reasoning is still occupying room in my conversation. Is there a single rule for the Claude API?**

No single rule covers it. Thinking blocks are the parts of a response that hold Claude's reasoning, and the model determines which blocks from earlier turns remain in the context. Check this for the specific model that you moved to. Thinking also counts against the context window, so include it when you plan a conversation's length.

The bill follows the same split. A block that stays is charged as input tokens at the length of the full thinking, not of its summary. A block that the API strips or drops isn't billed. Thinking block clearing removes earlier blocks, but Claude loses that reasoning and the prompt cache misses from the first cleared block.